**Q: Where's the field for limiting fetched page size? The Claude Console form for my Managed Agents agent only shows allow and block lists for the web tools.**

It is in the agent's **Raw** view. The agent form has allow-list and block-list controls for `web_search` and `web_fetch`, which correspond to `allowed_domains` and `blocked_domains`. The other two web tool settings are set in Raw: `max_content_tokens`, the `web_fetch` cap on fetched text entering context (binary content such as PDFs is not capped), and `user_location`, the approximate location for `web_search`. Both belong on the tool's `configs` entry in `agent_toolset_20260401`:

```json
{ "type": "web_fetch", "name": "web_fetch", "enabled": true, "max_content_tokens": 50000 }
```